**Why are there two `content` keys in a fetched page?**

*Defining types for Claude API web fetch output. I see `content` inside `content`. Which level holds what?*

For a plain-text page, each level has its own `type`:

```json
{
  "type": "web_fetch_tool_result",
  "tool_use_id": "srvtoolu_01HxbWnMRmbWyMfUtJKC45rA",
  "content": {
    "type": "web_fetch_result",
    "url": "https://example.com/article",
    "content": {
      "type": "document",
      "source": {
        "type": "text",
        "media_type": "text/plain",
        "data": "Full text content of the article..."
      }
    }
  }
}
```

The outer `web_fetch_tool_result` block carries the `tool_use_id` that ties it to the `server_tool_use` call. Its `content` is a `web_fetch_result` object with the `url`. The inner `content` is a `document`, and that document's `source` has the type `text`, the `media_type` `text/plain` and the page text in `data`. Starting at the block, the path to the text is `content.content.source.data`.